Four tools, all sharing the prefix `ZohoMCP_`, appear on a Claude marketplace listing for managing WorkDrive files and folders through natural language. Two of them begin with "get" after the prefix: `ZohoMCP_getFeatures` and `ZohoMCP_getSchema`. The remaining pair is `ZohoMCP_listTools` and `ZohoMCP_executeTool`. Together they make up the tool set listed for the Zoho WorkDrive MCP connector.